**`--case`, `--runs 1` and `--ablation none`**

These three flags of `claude plugin eval`, the Claude Code command that tests a plugin, combine to run one case a single time in a single arm. An arm is a set of runs made either with or without the plugin.

```bash
claude plugin eval . --case <case-name> --runs 1 --ablation none
```

Replace `<case-name>` with one of the directory names under `evals/`. The combination suits quick iteration, but one run is noisy. Confirm any change at the default of three runs before you trust it.